**Skill use when Cowork features run inside claude.ai chat**

*Some of our people have the mode on where Cowork's features live right in the chat. Where does their skill usage land in the analytics? I can't even find a field for it in a friend's output from another company.*

That mode is called Chat and Cowork unified. In Get Skill Usage (`GET /v1/organizations/analytics/skills`), a row's optional `chat_cowork_unified_metrics` object reports skill use recorded while members had it turned on. The object has two parts: `chat` for chat conversations and `sessions` for Cowork sessions.

Where Chat and Cowork unified is not available, the object is omitted from the response altogether, which could explain your friend's output, so parse it as optional. The endpoint needs a Claude Enterprise plan and a `read:analytics` API key.